**Why does Anthropic bother partnering with small business nonprofits and education programs?**

Anthropic's stated reason is public benefit. In its fall announcement for Claude for Small Business, the company said it believes AI adoption among small businesses could have significant public benefit through economic growth and employment. It gave that belief as the reason its Beneficial Deployments team works with organizations that support small business owners and entrepreneurs. The partnerships it named in the same announcement were with Goldman Sachs 10,000 Small Businesses, The DO's IncuVersity program, and Echoing Green.